**What falls under `authentication_error`**

In the Claude API, `authentication_error` is the type for HTTP 401, and it blames the credential. Typical causes are an API key that is malformed, one that has been revoked, and one that has expired. Two platforms widen the meaning:

- **Claude Platform on AWS:** the fault can lie in your AWS credentials or the SigV4 signature.
- **Claude Models on Google Cloud (Anthropic managed):** your Google Cloud credentials can be the cause.

One 401 is unrelated to credentials: the one whose message begins `CORS requests are not allowed for this Organization`.